Needing a Claude Code setting that can't be set centrally, or wanting to require developers to sign in, is the reason to leave managed settings (a file, MDM profile, or registry policy) on a developer's computer. In that case the managed settings must name your organization. Be aware that the file that requires sign-in also stops Claude Desktop from working there. Without either need, transfer the settings first and then delete every one from the computer. Either path makes Claude Code in the terminal and VS Code follow the Enterprise Admin Console of a Claude Desktop third-party (3P) organization.